**What do I write back for browser steps I never ran?**

*Claude sent `navigate`, `read_page` and `screenshot` in one turn. The navigation errored, so I halted. Can I just put "skipped" for the other two?*

Halting was right, but the wording for the remaining calls is fixed. With the Claude API's browser toolset (`browser_toolset_20260801`), the failed `navigate` gets a `tool_result` with `is_error: true` and your own description of what went wrong. Each later call in that turn, here `read_page` and `screenshot`, gets `is_error: true` and exactly this text:

```
Not executed: an earlier action in this turn failed.
```

All three results go in the next `user` message and echo `"toolset_name": "browser"`. Omitting one causes the request to be rejected.